**Clicked "Sign in with Amplitude" in Claude Tag settings. No window opened. Broken?**

Check whether your browser is blocking pop-ups. On the **Sign in to Amplitude as Claude** route of Claude Tag's Amplitude connector, that button opens a separate sign-in window, which a pop-up blocker can stop. Allow pop-ups for claude.ai in your browser, then click **Sign in with Amplitude** a second time. When the window appears, log in as the dedicated Amplitude user for the connector and approve access. The connector is saved only once that sign-in completes and the window closes, after which Amplitude's connector page opens with the credential marked **New**.